# Pre-launch checklist for an Inference hooks endpoint URL

Work through this list before handing a URL to your administrator. It applies to the AI security server, the HTTPS service that a Claude Enterprise organization builds so that Anthropic can ask it for allow or deny verdicts. Inference hooks are not offered to other kinds of organizations.

1. **Scheme and port.** The URL starts with `https://` and is served on port 443.
2. **Routable address.** The host is reachable from the public internet. Anthropic refuses private, loopback, and carrier-grade NAT ranges at connect time.
3. **IPv4.** The host has an IPv4 address. On a dual-stack host, Anthropic uses the IPv4 address. A URL whose host is `localhost` or an IPv6 address is refused.
4. **Certificate.** It validates against the public CA trust store.
5. **Your own domain.** The server sits on a domain you control. Anthropic's network policy blocks ngrok and similar reverse-tunnel services, so they are unsupported.
6. **Exact path.** Anthropic sends its `POST` to the whole URL as configured and appends no suffix. A path such as `/verdicts` is as good as any other, provided your server handles it.
7. **No redirects.** The configured URL is the final destination, and the server answers there without redirecting.

Once all seven items hold, the administrator sets the URL as the Inference hooks endpoint and tests the connection. The **Test connection** result reports the verdict that your server returned, so a server that allows everything produces an allow verdict there.